`name`, `model`, `system` and `tools` are arguments of `client.beta.agents.create()` in the TypeScript SDK for Claude Managed Agents. They define a reusable, versioned agent. A session means nothing without one, so `client.beta.sessions.create()` takes the ID of the agent made beforehand.

```ts
const agent = await client.beta.agents.create({
  name: "Release Notes Writer",
  model: "claude-opus-5-6",
  system: "You summarize code changes.",
  tools: [
    {
      type: "agent_toolset_20260401",
      default_config: { permission_policy: { type: "auto" } },
    },
  ],
});

const session = await client.beta.sessions.create({
  agent: agent.id,
  environment_id: environmentId,
});
```